The AWS half of a museum's audio-guide script generator is done: its EC2 instance can obtain signed identity tokens from AWS STS. The developer now needs to tell Anthropic to trust those tokens and doesn't know where to do it.

The Claude Console has a wizard for Workload Identity Federation (WIF), which lets a workload authenticate to the Claude API by exchanging such a token. The steps are:

1. Open the Workload identity page at `platform.claude.com/keys/workload-identity`.
2. Click **Connect workload**.
3. Select the **AWS** tile.

The wizard walks through three resources and creates them. It registers the federation issuer (the AWS account's STS issuer URL), creates a service account, and creates a federation rule that maps matching tokens to that service account. A developer who prefers scripting the setup can send the same values to the Admin API instead.